**I'm new to this story and curious about the non-technical side. My understanding is that Rakuten and Anthropic say they share some values about AI, beyond Rakuten just liking the product. Have I got that right?**

Yes. In Anthropic's telling, in its customer case study on Rakuten, the company's AI journey with Claude Code is built on values that Rakuten and Anthropic share around developing helpful, honest and harmless AI. The stated aim of that journey is to responsibly transform how software is created and delivered to customers. Values also figured in the adoption decision: the case study says Anthropic's commitment to responsible AI aligned with Rakuten's values and, together with a seven-hour autonomous coding run, convinced leadership that Claude Code could transform the development process.